A seed-catalog company builds its admin form by turning every limit it can read into an editable box. Saving the box for the number of waiting bulk requests fails every time with a 400 error.

That box maps to `enqueued_batch_requests`. The list endpoints of Claude Platform's Rate Limits API can return this limiter type, but it can't be set, and sending it to the Set Workspace Rate Limits endpoint returns a 400 error.

On a group whose `group.type` is `batch`, exactly one type can be set: `requests_per_minute`. A valid request body looks like this:

```json
{"limits": [{"type": "requests_per_minute", "value": 50}]}
```

The form should display `enqueued_batch_requests` as read-only and leave it out of the request, since one invalid entry fails the whole update. The endpoint needs Admin API credentials and is not available on Claude Platform on AWS.